One request is enough to both summarize a long Claude conversation and get the next reply. The developer attaches a token threshold to regular Messages API calls, and whenever a call's input reaches it, the API writes a summary of older context in the middle of that call and carries on. This single-request behavior, with no separate call devoted to summarizing, is what threshold compaction (beta) provides.